**`claude --continue` and `claude --resume` do not restore launch flags**

In the Claude Code CLI, `claude --continue` and `claude --resume` reopen a saved session, which is a conversation tied to a project directory. They don't bring back flags from the original launch, so pass these again: `--mcp-config` for MCP servers, `--plugin-dir` for plugins, `--add-dir` for directories, `--settings` for extra settings, `--fallback-model` for fallback models, and `--tools`, `--allowedTools` and `--disallowedTools` for tool access.

Two cases are exceptions. Don't repeat launch flags when you reopen a background session that is still running, or when you resume a stopped background session by its full session ID with `--bg`.